Moving from the Start tier to the Build tier doubles one Claude Platform limit from 1,000 to 2,000 requests per minute, and moving to the Scale tier doubles it again to 4,000. The model named in a batch makes no difference, because every model shares the same allowance. These numbers are the RPM limit of the Message Batches API, a limit to all API endpoints that is part of that API's own rate limits.